A partner at a management consulting firm is weighing an AI spreadsheet product and asks whether the person running it has ever lived through the long back-and-forth of getting a client to approve a model.

In the case of Shortcut, the AI-powered spreadsheet tool from Fundamental Research Labs, the answer is yes. Nico Christie, a co-founder of Fundamental Research Labs, leads Shortcut. According to Anthropic's case study of the company, Christie previously worked in financial consulting, where a team could spend weeks iterating on a single model before getting client sign-off. Christie compared the present moment to an earlier shift in software work: "AI is coming for spreadsheets now the same way it did for coding." That remark is Christie's own view, as quoted in the case study.